A medical records technician is working with older scanned notes, and in one of them the line giving a lab result is garbled: the test name is legible but the number is not. She wants to know how an extraction should handle text that is there but cannot be read with confidence. The clinical-note-extract skill in Anthropic's anthropics/healthcare GitHub repository has a specific entry for a span, or passage of note text, that is present but unreadable, redacted or ambiguous:

```json
{"name": "...", "value": null, "span": "<the unclear text>", "null_reason": "mentioned_unclear"}
```

The value stays null, the unclear wording is kept in `span`, and the reason is `mentioned_unclear`. That reason differs from `not_mentioned`, which the skill uses when the note has no candidate text at all.